**New to Claude Managed Agents. Where do I see subagents starting and stopping?**

Watch the session-level event stream, `/v1/sessions/{session_id}/events/stream`. In Claude Managed Agents (beta) this stream is called the primary thread, and it gives a condensed view across all the session threads in which individual agents work. Four lifecycle events show up there:

- `session.thread_created` announces a new thread and includes `session_thread_id` and `agent_name`.
- `session.thread_status_running` signals that a thread began activity.
- `session.thread_status_idle` says the thread's agent is awaiting input, and its `stop_reason` explains why the agent stopped.
- `session.thread_status_terminated` marks a thread that has ended and takes no more input.

One connection to that endpoint is enough to follow the start and end of each subagent's work, though not its full activity.